**Reading `400`, `403` and `404` from a plugin update**

Each status points to a different mistake when updating a plugin through the Claude Enterprise Plugins API. With `403`, the plugin belongs to a member. With `404`, the version ID is not one of this plugin's versions; look it up in the versions list. With `400`, the body may hold an additional field, omit the version, send `null`, send `latest`, or send a value without the `pluginver_` prefix. `POST /v1/organizations/plugins/{plugin_id}` accepts exactly one field, the mandatory `served_version_id`.